`ResultType` is the type of the `resultType` field on `Result` in Model Context Protocol (MCP) proposal SEP-2322, Multi Round-Trip Requests (created 2026-02-03). The value `"complete"` means that the request completed successfully and the result contains the final content. The value `"input_required"` means that the request is incomplete and the result contains an `InputRequiredResult` object. The union ends in `string`, which leaves it open to extensions.

```typescript
export type ResultType =
 | "complete"
 | "input_required"
 | string;
```